The MCP connector is one of the few inputs that Claude's Messages API accepts but the token counting endpoint does not. When a request to `messages/count_tokens`, the Claude API method that counts input tokens before a message is sent, uses the MCP connector, the response is an `invalid_request_error`. For requests that use MCP servers, the tokens used are reported in the `usage` object of the Messages API response.